Priya runs the online side of a kitchenware brand and spends much of her week downloading product data into a spreadsheet, fixing it, and uploading it again. She wonders whether she could just talk to an assistant about her products and have it work on the real data.

Merchkit, a plugin listed in the Claude marketplace, is aimed at that. It describes itself as an AI-Native product catalog built for agentic commerce, under the labels PIM / PXM / Product Feed / Agentic Commerce Optimization. According to its listing, once Merchkit is connected to Claude, a user works on the live catalog in conversation, with no exports, no spreadsheets and no switching tabs. Priya would add it from the marketplace page with the "Add to Claude" button, then ask about her products in the chat instead of moving files back and forth.